**Q: A coworker mentioned a Code with Claude talk where someone from GitHub explained how Copilot keeps costs down. I think it was GitHub's CPO presenting with a person from Anthropic. Do I have that right?**

Yes. The Code with Claude session on caching, harnesses and advisors when building on Claude at GitHub scale featured two speakers: GitHub CPO Mario Rodriguez and Anthropic's Brad Abrams. Cost was half of their subject. Rodriguez and Abrams broke down how GitHub's Copilot team pushes quality up and costs down at scale. Scale is central to the topic because, by Anthropic's account, the Copilot team ships Claude to millions of developers. Anthropic's page for the session includes a link to watch the recording.